The Long-Horizon Coding Agent Demo (anthropics/riv2025-long-horizon-coding-agent-demo, archived) uses seven GitHub Actions variables. `AUTHORIZED_APPROVERS` is a comma-separated list of GitHub usernames who can approve builds. `AWS_REGION` names the deployment region, for example `us-east-1`. `AGENTCORE_AGENT_ID` is the runtime ID from `make create-runtime`, and `APP_CDK_STACK_NAME` is the stack name for the agent-generated app, such as `canopy-app-stack`. The CDK deploy outputs the remaining three: `PREVIEWS_BUCKET_NAME`, `PREVIEWS_CDN_DOMAIN` and `PREVIEWS_DISTRIBUTION_ID`, the last used for CloudFront cache invalidation.